No later pass can bring back a fact that the extraction step never pulled out of a contract, according to the README of the Claude for Healthcare contracts skill. Small models, the authors found, read past disguised vocabulary: haiku caught 72% of such facts in their test, while opus caught 100%. The README therefore attributes this measure to the capability of the model itself, and sums the lesson up as "paraphrase recall is capability".